**I filled `expires_at` with a number of seconds and `mcp_server_url` with Slack's token endpoint. Did I get those two right for an `mcp_oauth` credential in Claude Managed Agents?**

Both need changing. In an `mcp_oauth` vault credential, `mcp_server_url` names the MCP server that the credential is for, which for Slack is `"https://mcp.slack.com/mcp"`. The token endpoint has a separate field, `token_endpoint`, inside the `refresh` hash. The `expires_at` field gives the access token's expiry as a timestamp such as `"2026-04-15T00:00:00Z"`. In the Ruby SDK, both fields sit directly in the `auth:` hash passed to `client.beta.vaults.credentials.create`. The fragment below shows them without the `refresh` hash.

```ruby
auth = {
  type: "mcp_oauth",
  mcp_server_url: "https://mcp.slack.com/mcp",
  access_token: "xoxp-...",
  expires_at: "2026-04-15T00:00:00Z"
}
```